Long refactoring sessions are routine for a data engineer who alternates between models in Claude Code. Her user settings hold one token window for automatic compaction, and she edits the number each time she moves to Opus 5.5.

From Claude Code v2.1.288, she can store a window per model. Inside a `modelSettings` entry, which holds options for one model, `autoCompactWindow` takes a token count of `100000` or more, or `"auto"` for the window tuned for that model:

```json
{
  "modelSettings": {
    "claude-opus-5-5": {
      "autoCompactWindow": 300000
    }
  }
}
```

The `/autocompact` command saves its value to this same field, so she can set it without opening the file. For Opus 5.5, the entry takes precedence over a top-level `autoCompactWindow` in the same settings file.